# Worked example: reading routes after a fold

Suppose Claude, following the single-agent-loop skill from Anthropic's single-agent-loop-kit repository, has folded one subagent into a skill and run the eval as variant `v1`. The fold required a small edit to the main agent's prompt. The skill holds that such an edit reaches every task: each sentence and tool definition is paid for on every call and can change the routing of unrelated tasks. Claude kept the edit minimal and recorded it exactly in `change.md`.

Claude runs `compare.py` and reads "Paths that changed", because a task can keep passing while it travels through an extra agent. It passes `--exclude` for the main agent and for the removed agent, whose route is meant to move, so what remains is unintended. In this example, task `t10`, which the fold should not touch, shows a new route. Claude opens its trace and reports the move with its cost in model calls and tokens, and whether the unchanged system varies the same way from rep to rep. Had the rows not recorded which agents ran, the section would be missing and Claude would say routes were not checked.

The output also scores the change worse on `t01`, in a single rep that may be noise. The task is off the changed path and its trace reveals no cause, so Claude recommends more reps in place of keep, fix or revert. Both tasks qualify: `t01` for its single-rep score change, `t10` for its moved route. Four more reps each is the skill's reasonable start, sized per side with:

```text
estimate.py <flow dir> <variant> --only <ids> --reps 4
```

Two tasks, four reps and two sides make 16 conversations. The check-in gives the token estimate and ends: "Rerun t01 and t10 first, 16 conversations? rerun / keep / revert".